A chess-coaching company offers lessons on its website and also runs a connector. An engineer proposes a tidy layout: one OAuth app for each, both letting students log in with Claude accounts. The result could be one student with two accounts and a lesson history split between them. With signing in with Claude, a beta feature, every OAuth app receives a different user identifier (`sub`) for the same person. The value that the website's app gets would not equal the value that the connector's app gets. Sign-in should therefore stay on one production app for the life of the integration. A single app can serve both entry points: when the product and the connector use different redirect URIs, the engineer adds the other one on the app's **Settings** tab in the Claude Console and clicks **Save changes**.